Keeping an answer tied to the right passages matters when a Claude API request carries a long document, say a city's transit plan, and asks only about bus routes. The developer can order the work in two stages: first Claude extracts the passages about buses word for word, then it answers. Current Claude models, among them Claude Haiku 4.5 and Claude 4.6 and later, are helped by that first stage to concentrate on relevant text and set aside everything else. The technique is called grounding responses in quotes.